A research lead named Jonas sees that one analyst's Claude cost is far above the others'. He would like to know whether it comes from the text processed, from searching the web or from running code.

The legacy `GET /v1/organizations/analytics/user_cost_report` endpoint, for Claude Enterprise organizations with a `read:analytics` API key, offers two groupings for this. With `group_by[]=cost_type`, a user gets one row per cost component: tokens, web search and code execution. With `group_by[]=token_type`, a user gets one row per token type, each carrying `cost_type: "tokens"`. Combining them gives the most detail, namely the per-token-type rows plus the web-search and code-execution rows:

```
GET /v1/organizations/analytics/user_cost_report?starting_at=2026-03-01T00:00:00Z&group_by[]=cost_type&group_by[]=token_type
```

These extra rows do not count toward `limit`, so a page may come back with more rows than Jonas asked for.